Why did one worker in a run summarize the wrong files? In Claude Managed Agents (beta), answering that starts with what the dynamic workflow told the worker's thread, and the API keeps two pieces of evidence. The opening assignment sits on the thread's own event stream as `agent.thread_message_received`. If the workflow also defined the agent for that thread, the instructions it was built with are in `system` on the thread's `agent`. Both come directly from the API, although the workflow that produced them does not.